**Choosing the day, time zone and sections of a weekly digest**

Teams differ in which day they report, which time zone they work in and which sections their status post needs. With Claude Tag, where Claude works in the team's channel, all three are stated in the message that creates the weekly status routine, the scheduled job that posts the digest. A team that reports on Fridays, for example, names Friday in that message, along with its time zone and its list of sections.